`toBuilder()` on a `MessageCreateParams` instance in the Anthropic Java SDK returns a builder for producing a modified copy of a Claude API request. Here the copy raises the token limit:

```java
MessageCreateParams params = MessageCreateParams.builder()
    .maxTokens(1024L)
    .addUserMessage("Hello, Claude")
    .model(Model.CLAUDE_OPUS_5_6)
    .build();

MessageCreateParams modified = params.toBuilder()
    .maxTokens(2048L)
    .build();
```

After this runs, `modified` has a `maxTokens` of 2048 while `params` still holds 1024. Changes made to a builder never reach an object that has already been built.